**We're building a log viewer for headless Claude Code runs and want a full transcript of each subagent, including what it wrote and its thinking. Which option does that?**

Use the `--forward-subagent-text` flag, or set the `CLAUDE_CODE_FORWARD_SUBAGENT_TEXT` environment variable. Either one is enough. By default, after a run's first message, the `stream-json` output of `claude -p` carries that run's `tool_use` and `tool_result` blocks. With either option on, Claude Code adds the run's text and thinking blocks, so you can reconstruct each run's transcript.

Group messages by `parent_tool_use_id` to keep the runs apart. For a forked skill (one that runs in a subagent) that Claude starts with the Skill tool from the main conversation, text and thinking blocks require Claude Code v2.1.265 or later.